A config file and certificates are ready on disk for a car wash chain's loyalty-points assistant, whose tools stay on a private host. What the developer lacks is the container that reads those files: which image to pull, and where inside it the files belong.

That container is the proxy of an MCP tunnel, the Claude Platform feature (research preview, access by request) that lets Claude call a private MCP server. The quickstart defines it in `docker-compose.yaml`:

```yaml
services:
  mcp-proxy:
    image: us-docker.pkg.dev/anthropic-public-registry/images/mcp-proxy@sha256:d243d30642d39857a0579e465cb3b9bf3ae7c1141e83143bb6856777a31467a5
    volumes:
      - ./config/mcp-proxy.yaml:/etc/mcp-gateway/config.yaml:ro
      - ./data:/data:ro
    restart: unless-stopped
```

The image is pinned by its sha256 digest. The proxy config is mounted at `/etc/mcp-gateway/config.yaml`, a different name from the local file, and the certificate directory `./data` is mounted at `/data`. Both mounts end in `:ro`, which makes them read-only.